A remembered header, limit or price may have gone stale by the time someone tunes a Claude API application for speed, and the same holds for parameters and availability. Written guidance can age in that way too. Such details are therefore read from a documentation page fetched during the session, which takes precedence over the built-in latency guidance in any conflict. The claude-api skill's `/claude-api latency-optimize` workflow makes this one of its six fixed ground rules.